Omar has just started attending a Model Context Protocol (MCP) Working Group and addresses all his questions to the project's founders, from meeting agendas to a proposed change in the spec. He wonders who is actually supposed to decide what.

SEP-2148, the MCP Contributor Ladder (a Specification Enhancement Proposal created 2026-01-15, Final status), splits decisions across three levels. Maintainers, Working Group (WG) Leads and Interest Group (IG) Facilitators handle day-to-day decisions within their scope, which covers his agenda question. Core Maintainers step in on escalation, on cross-cutting issues, or when required, as with spec changes and Maintainer approval, so his spec proposal reaches them. The Lead Maintainer, a role reserved for project founders, intervenes in only two cases: a contested governance decision, or Core Maintainers being unable to reach consensus.